`starting_at` is a required parameter on `GET /v1/organizations/analytics/usage` and `GET /v1/organizations/analytics/cost`, the beta Usage and Cost Analytics endpoints of Claude Platform. It sets the start of the reported range and has two constraints: it must fall on or after 2026-01-01, and it must lie within the last 456 days. A single request can span at most 31 days, or 24 hours when the time buckets are `1m` wide. Longer ranges have to be split across requests.